Tomás maintains internal tooling at a game studio. Colleagues tell him that his Claude Code add-on for build tasks sometimes fails to activate, has grown too long, and stumbles on unusual inputs. He wonders which fixes usually help. The skill-development skill in Anthropic's plugin-dev plugin lists five common improvements for iterating on a Claude Code plugin skill:

- Strengthen trigger phrases in the description.
- Move long sections from SKILL.md to references/.
- Add missing examples or scripts.
- Clarify ambiguous instructions.
- Add edge case handling.

Trigger phrases are the exact phrases users would say, placed in the frontmatter description, which helps determine when Claude uses the skill. The first item therefore addresses the activation complaint. Moving sections to references/, a directory loaded as needed, shortens SKILL.md, and edge case handling covers the unusual inputs.